# The deployment object in the Claude API's Managed Agents beta

When Create Deployment (`POST /v1/deployments`) succeeds, the Claude API answers with status 200 and an object whose `type` is `"deployment"`. Its `id` begins with `depl_`, as in `depl_011CZkZcDH3vPqd7xnEfwTai`. An abridged version of Anthropic's sample response looks like this:

```json
{
  "id": "depl_011CZkZcDH3vPqd7xnEfwTai",
  "type": "deployment",
  "agent": {"id": "agent_011CZkYpogX7uDKUyvBTophP", "type": "agent", "version": 1},
  "status": "active",
  "paused_reason": null,
  "archived_at": null,
  "async_tools": {"type": "disabled"},
  "metadata": {},
  "resources": [],
  "budget": {"type": "limit", "max_list_cost": {"amount": "2500", "currency": "USD"}}
}
```

The complete sample also contains `created_at`, `updated_at`, `description`, `name`, `environment_id`, `initial_events`, `schedule` and `vault_ids`.

**Agent.** The sample request identified the agent only as `{"id": "agent_011CZkYpogX7uDKUyvBTophP", "type": "agent"}`, with no version. The response fills one in and reports `"version": 1`.

**State.** This deployment is `active`, with null values for both `paused_reason` and `archived_at`. The `archived_at` check matters because archived deployments also report `active`; only a set `archived_at` tells them apart. Async tools are shown as disabled, and both `metadata` and `resources` are empty.

**Budget.** The budget is a spend ceiling stamped onto each session that the deployment creates, and the field is absent when none is set. It has the type `limit` and a `max_list_cost` made of an `amount` and a `currency`. The amount is a string that counts cents, which makes `"2500"` in USD equal to $25.